Tide tables, berth bookings and fuel sales go into a report that a marina operator wants ready each night. Its one developer would rather not look after a scheduler just to kick off an agent.

The marina already has self-hosted Claude Managed Agents, which is available by request through the Anthropic account team, so a scheduled deployment fits. It runs an agent at set times without anyone starting it, and the server opens a new session for each run. It is meant for work that repeats, where you don't want to maintain a scheduler of your own.

One setup rules it out. If the marina's own authorization service replaces the built-in roles, scheduled deployments aren't available, and any existing ones stop running without an alert. In that case a scheduler such as cron has to start each session.